The `worker-classification` skill, part of the employment-legal plugin in Anthropic's claude-for-legal repository, says it is not a substitute for outside counsel on close calls. It names three situations that should always get a human review before the engagement starts: jurisdictions that use a strict test, contested prongs (parts of a classification test whose application to the facts is unsettled), and prior-audit situations.